**Q: Is there a single token-rotation procedure for Claude Enterprise MCP tunnels, or does it depend on why I'm rotating?**

A: The reason matters. For a planned change, you replace the connect token, the credential that the tunnel client reads at startup. The order is fixed: move every install of the tunnel onto the new token, and have an Owner revoke the old one only after that. An install disconnects when its token is revoked, which is why revocation comes last.

A leaked token is a separate case. Skip the replacement steps and follow the procedure for responding to a leaked credential. That holds even when the tunnel is a research preview tunnel.